**Comparing an API Skill and a Workflow Skill in the Remote.com Plugin**

The Remote.com plugin in the Claude marketplace includes eight skills: `remote-api-auth`, `remote-api-forms`, `remote-api-integration`, `remote-api-onboarding`, `remote-api-webhooks`, `remote-payroll-and-payslips`, `remote-reporting` and `remote-time-off-workflow`. Setting two of them side by side shows how widely their subjects range.

| | `remote-api-forms` | `remote-time-off-workflow` |
|---|---|---|
| Subject | Remote.com's dynamic JSON-Schema form endpoints | Time-off requests, leave balances and public holidays in Remote |
| Actions | Builds request bodies and validates them | Submits, approves, declines or cancels requests, checks balances, manages holidays |
| Example of when to use it | Fetching a form schema | A user mentions PTO (paid time off), vacation, sick days, leave or days off |

The forms skill works at the level of the REST API. Its own description calls the JSON-Schema form endpoints "the schema-first mechanism behind most REST writes." That wording says most writes, which is narrower than all of them. A request body that has to be constructed or checked for one of these endpoints is work for `remote-api-forms`.

The time-off skill is described in terms of leave itself. It spans both sides of a time-off request, since submitting and cancelling appear alongside approving and declining. Someone who asks in Claude Code how much vacation balance remains, or who wants a sick day submitted, is raising the topics that `remote-time-off-workflow` is meant for.